Camera and microphone access for live artifacts, the interactive pages saved on a device by Claude Desktop on third-party (3P), stays unavailable until an administrator allows it. Once it's allowed, the user is prompted before a page first uses either one, and can revise that decision later in the page's **⋯** menu under **Permissions**. Whatever the page captures may be saved or sent to Claude. Administrators should update devices to version 20.3155.0 or later first, then set `artifactsDeviceAccessEnabled` to `true`.